An empty list overwrites what a Claude SDK had accumulated so far from a stream, while a missing key or a `null` usage counter leaves the earlier value in place. Presence is what decides the outcome, with `null` usage counters treated as if they had been left out. This is the shared rule for applying `message_delta` fields, given to contributors in the CLAUDE.md file of the anthropic-sdk-typescript repository.